A lock icon marks the finished rows in a shipyard's internal checklist app, and the rule is simple: if somebody has signed off on a Claude security control, lock the row. One locked row turns out to be waiting for another review.

The app reads the Security posture endpoint of Claude Platform's Compliance API (`GET /v1/compliance/organizations/{organization_id}/security_posture`), where the sign-off is the `attestation` object with the fields `state`, `attested_at`, `comment` and `attested_by`. The response can show an attestation while it is not in effect, as in this abridged entry:

```json
{
  "id": "oauth_conditional_access",
  "status": "not_attested",
  "rating": "not_attested",
  "attestation": {
    "state": "review_due",
    "attested_at": "2026-11-02T09:30:00.008771Z",
    "comment": null,
    "attested_by": {
      "type": "user_actor",
      "user_id": "user_01AbCdEfGhJkLmNpQrStUvWx"
    }
  }
}
```

The object is non-null, yet the control counts as `not_attested`. The locking rule should read `rating` for the result and `state` for whether the attestation is in effect.